A vice president has an introductory call with a seller's adviser tomorrow. She already has the numbers, but she needs a view: the argument for the deal, the argument against it, and what to ask.

Step three of the `deal-screening` skill, found in the private-equity plugin of Anthropic's anthropics/financial-services repository, is a quick assessment that covers this. It tells Claude to provide:

- **Verdict**: Pass, Further Diligence or Hard Pass
- **Bull case**: 2-3 bullets on why this could be a good deal
- **Bear case**: 2-3 bullets on key risks and concerns
- **Key questions**: what would need answering on a first call

The assessment follows the step that checks the deal against the fund's investment criteria. The key questions give the vice president her call agenda. The repository treats such output as a draft for a qualified professional to review.